**Q: What actually makes up a skill in Claude Code? Is it one file or something bigger?**

A skill in Claude Code is a folder, and the one file that defines it is `SKILL.md`. That file holds three things: a name, a description, and the procedure itself. The description matters more than it looks, because it is what triggers the skill. The procedure is the set of steps Claude follows once the skill has fired.

The folder isn't limited to `SKILL.md`. It can also carry supporting material, such as a reference file or scripts, but the name, the triggering description and the procedure all live in `SKILL.md`.